Writing `example.*` in a Claude Code sandbox domain list has no effect: no host matches a pattern whose asterisk sits at the end or in the middle of the name. The form that does work puts the asterisk in front, so `*.example.com` picks up the subdomains of `example.com`. The rule governs `sandbox.network.allowedDomains`, which pre-allows outbound traffic from sandboxed commands, and `sandbox.network.deniedDomains`, which blocks it.